# How to add a second Claude Managed Agents environment to an EKS cluster

The self-hosted sandboxes of Claude Managed Agents run on Kubernetes through the Helm chart `cma-sandboxes`. One Helm release holds the sandboxes of one environment, in a namespace of its own, so a second environment needs a second release.

**1. Prepare the namespace.** Create a new namespace and label it the same way as the first. Give it its own Secret and its own certificate. The certificate's name is the Service address of the new namespace.

**2. Check the shared settings file.** Both releases install from the same file, here `cma-values.yaml`. With `platform: eks`, that file must not mention `runtimeClass.create` at all.

**3. Install with the flag.** Turn off RuntimeClass creation on the command line, for this release only:

```sh
helm install cma-second oci://us-docker.pkg.dev/anthropic-public-registry/sandboxes/charts/cma-sandboxes --version <version> --namespace cma-second -f cma-values.yaml --set runtimeClass.create=false --wait
```

The RuntimeClass, which is the object the sandboxes run under, is cluster-wide. The first release created it, and Helm will not create an object that a different release owns. Moving `runtimeClass.create: false` into the shared file is not a shortcut: the first release would read it at its next upgrade and remove the RuntimeClass for every environment.

**4. Upgrade each release separately.** The first release, `cma`, upgrades with the newer version and the same file, without the flag:

```sh
helm upgrade cma oci://us-docker.pkg.dev/anthropic-public-registry/sandboxes/charts/cma-sandboxes --version <newer version> --namespace cma -f cma-values.yaml --wait
```

The second release, and any later one, repeats `--set runtimeClass.create=false` on every `helm upgrade`. After upgrading, run `preflight` again, using a build from the tag of the release you moved to.